A computer science student named Tomás has his first Zoom App server running on his laptop on port 3000. He wonders what address he can give Zoom for an app that so far exists only on his own machine.

The Debugging Guide in the `zoom-apps-sdk` skill of the Zoom plugin for Claude answers this with ngrok, a tool that provides an HTTPS tunnel to a local server. The guide calls the tunnel required, because Zoom Apps need HTTPS.

Tomás installs ngrok from https://ngrok.com and then starts the tunnel:

```bash
ngrok http 3000
```

He copies the resulting URL, which has the form `https://xxxxx.ngrok.io`. That HTTPS address is the one he uses for his app's settings in Zoom Marketplace during local development.